# Observed Usage and Survey Sentiment Compared

The 2026 State of AI Agents Report sets two kinds of evidence side by side. One is Anthropic's 2025 Economic Index, which analyzed over 3.5 million anonymized Claude conversations. The other is the report's survey, conducted with Material. The three themes below show how they line up.

**Delegation**
- *Index:* Over eight months, directive conversations, where users hand over complete tasks, went from 27% to 39%. Automation usage passed augmentation, meaning collaborative use, for the first time. Whether better models or growing trust in delegation caused this is left open.
- *Survey:* 97% of respondents expected increased efficiency gains from their agentic deployments over the next 12 months.
- *The report's reading:* Enterprises delegate more than they collaborate, using AI as a workhorse inside workflows and not necessarily as a thought partner.

**Cost and value**
- *Index:* Usage rates were highest for the most expensive tasks. Businesses deployed where model capabilities were strong and automation created real economic value.
- *Survey:* 96% of respondents felt optimistic about the business impact of AI agents at their company.
- *The report's reading:* The pattern suggests that technical decision makers should base ROI calculations on business outcomes instead of token costs.

**Concentration**
- *Index:* Computer and mathematical tasks made up 44% of Claude's API traffic, nearly half.
- *Survey:* Nearly all organizations were adopting coding agents. Similarly quantitative tasks came next, including supply chain optimization and financial planning.
- *The report's reading:* Usage is concentrated in predictable places.